`enabled`, `user_location` and `max_content_tokens` are settings for the web tools, `web_search` and `web_fetch`, in Claude Managed Agents (beta). All three go on the toolset `configs` entry. The first turns a tool on or off. The second localizes search. The third puts a cap on the amount of fetched content that is returned to the agent.